`/permissions` in Claude Code pre-allows common safe commands, and the resulting rules can be checked into your team's `.claude/settings.json`. It is the recommended alternative to skipping permissions entirely, since you get fewer prompts while keeping an auditable allowlist. Full wildcard syntax is supported, as in these two rules:

```
"Bash(bun run *)"
"Edit(/docs/**)"
```